A typo in a model name won't produce an error from Claude Platform's beta Usage and Cost Analytics API. The misspelled `models[]` filter just matches no rows, which looks like zero spend. IDs that the API doesn't recognize behave the same way, as do `service_tier`, `workspace_id` and `api_key_id` filters on Claude Enterprise. A different cause of blank output is timing: when nothing has landed for any portion of the requested range, `data` is empty and `data_refreshed_at` is `null`.